**`access_type`, `external_user_details` and other user profile additions (Anthropic TypeScript SDK)**

`access_type` took the place of `relationship` on beta user profiles in version 0.123.0 (2026-09-01) of the Anthropic TypeScript SDK, which removed `relationship` and added `external_user_onboarded_at`. Version 0.125.0 (2026-09-10) added the `user-profiles-2026-09-04` beta value and `external_user_details`. Version 0.126.0 (2026-09-15) added a `workspace_id` parameter to the user profiles methods.